**Q: I'm curious what a worker in a math-proof siege is actually told. What's in its prompt?**

The siege skill (`/math-proof:siege`) uses one fixed worker prompt. It tells the worker to read its task file, DIR/{Q}.md, first and to write its answer to DIR/{Q}.answer.md as it goes. DIR is the run directory's absolute path, and {Q} is the query file stem, such as round2_q3, extra_q1, r3_q2 or r3_verify. When the worker has finished, whatever the outcome, the file's last line must be exactly:

```
=== END OF ANSWER {Q} ===
```

For round2_q3, that line is `=== END OF ANSWER round2_q3 ===`. The prompt ends with the verbatim problem statement, taken from DIR/problem.md, for reference.